Preparing for a meeting, getting up to date on a missed email chain, and tracking down a message one remembers having sent are three use cases given together on claude.com. They appear in the Claude marketplace's description of the Gmail connector, which connects Gmail to Claude so that Claude can search through the user's messages and read entire email threads.